For Anthropic's back end to reach your OAuth authorization server through a Claude Platform MCP tunnel (research preview), the tunnel proxy needs a route to that server, followed by a restart using `helm upgrade` or `docker compose restart mcp-proxy`. If the MCP server is already configured as `mcp: http://your-mcp-server:8080`, add an entry such as `auth: http://your-auth-server:8080` beside it. Both entries belong to the proxy's `routes` map.